Whenever a test fails in his carpooling app, a developer copies the broken function into a small script, sends it to Claude through Anthropic's TypeScript SDK, reads the reply, pastes the fix back and repeats. He is acting as the go-between for every step.

Claude Code fits this job better. It is an agentic coding tool, meaning that a developer delegates coding tasks to Claude through it. A client SDK such as the TypeScript one is for calling the Claude API directly, so the developer must send each request and handle each response. Claude Code sits at a higher level and brings the agent loop, tool execution and runtime with it. He retires the copy-and-paste script and hands the bug fix to Claude Code as a task. The TypeScript SDK remains the right tool wherever the carpooling app's own code calls the Claude API.